**Got a server error from the Claude API while Terraform was creating a service account. An error means nothing was created, correct?**

Not necessarily. After a server error or a dropped connection, the object might exist even though Terraform state has no record of it. The Anthropic Terraform provider (`anthropics/anthropic`) doesn't retry most creates in those two situations, because a retry could produce a duplicate.

So treat the outcome as unknown until you've looked. Check whether the service account is there. If it is, import it into state before you apply again, using the import ID format shown on the resource's Terraform Registry reference page. Without the import, the next apply can create a duplicate or fail.